**Test plan: finding history edits before a Claude Opus 5.6 launch**

*Goal.* Show that a Messages API application never changes content ahead of a thinking block that it sends back. Claude Opus 5.6 enforces this with a prefix check on the `system` prompt, `tools`, and earlier messages, and by default it answers a mismatch with a "bound to a different conversation" 400 error.

*Step 1: run the prefix check test on Claude Opus 5.6.* This test exposes edits that were missed while reading the code. A team on Claude Opus 5.5 may begin there, but that run leaves two things uncovered: progress updates and MCP tool lists. Steps 2 and 3 therefore need Claude Opus 5.6.

*Step 2: exercise long tool loops.* Progress updates are the `thinking` blocks that hold text between tool calls. Confirm that the application returns each of them, and every empty `thinking` block, in the position where it first appeared.

*Step 3: inspect MCP connector requests.* Without a pinned tool list (beta), a change to an MCP server's tools can fail the check. Confirm that each list is pinned.

*Step 4: don't treat a clean batch as a pass.* A Message Batches item that fails the Claude Opus 5.6 check receives no error by default. The API can drop the failing thinking blocks instead, so a batch without errors doesn't show that the histories were append-only.

*Exit criteria.* The prefix check test passes on Claude Opus 5.6, conversations with progress updates are among the cases, and no MCP connector request relies on an unpinned list.